Elena, a technical writer at an engineering consultancy, maintains the skills for her team's agent on Amazon Bedrock. She is about to reorganize some folders and wants to confirm which location the agent's configuration points to.

She can check with the Get Agent (Amazon Bedrock) endpoint of the Claude API beta. The request `GET /anthropic/v1/agents/{agent_id}` returns the Managed Agents agent, and the example response contains a `skills` array. Its one entry has two fields, a `type` of `sandbox_path` and a `path`:

```json
"skills": [
  {
    "path": "/workspace/skills",
    "type": "sandbox_path"
  }
]
```

In this example the entry refers to skills by the location `/workspace/skills` instead of by a name or an ID. Elena reads the `path` value in her own agent's response and compares it with the folder layout that she plans.